Daniel administers an insurance-quote tool whose team reaches Claude with AWS credentials. He has an access key, a secret and a session token, and he needs to remove a closed customer's record.

On Claude Platform on AWS, the Delete User Profile call goes to a regional `aws-external-anthropic` host and is signed with SigV4, the AWS request-signing scheme. After the tool stops sending the profile's `uprof_` ID, Daniel runs:

```bash
curl https://aws-external-anthropic.$AWS_REGION.api.aws/v1/user_profiles/$USER_PROFILE_ID \
    -X DELETE \
    -H 'anthropic-version: 2026-10-21' \
    --aws-sigv4 "aws:amz:$AWS_REGION:aws-external-anthropic" \
    --user "$AWS_ACCESS_KEY_ID:$AWS_SECRET_ACCESS_KEY" \
    -H "x-amz-security-token: $AWS_SESSION_TOKEN" \
    -H "anthropic-workspace-id: $ANTHROPIC_AWS_WORKSPACE_ID"
```

The region appears in both the hostname and the signing string, the session token goes in `x-amz-security-token`, and `anthropic-workspace-id` carries the workspace ID.